**Does `helm upgrade` for the self-hosted Claude Managed Agents server need a custom timeout, or is `--wait` enough?**

It depends on database size. From the top directory of the new release's archive, the standard Kubernetes command is:

```bash
helm upgrade cma-server kubernetes/server/chart --namespace cma-server -f cma-server-values.yaml --wait
```

For a database larger than a few gigabytes, append `--timeout 30m`. The new release migrates the database before it starts the server, and the flag makes Helm wait for that migration.

Two cautions apply. The copied `cma-server-values.yaml` needs `release: 0.20.0` at its top level when upgrading to 0.20.0, or the command fails. And with autoscaling, this command doesn't start servers that you stopped; those need separate steps.